**Comparison: Expected and Unacceptable Conduct in anthropics/claude-for-financial-advisors**

The Code of Conduct in Anthropic's anthropics/claude-for-financial-advisors repository, home of the Claude for Financial Advisors plugin for Claude Cowork, sorts behavior into two lists of five items.

| Expected behavior | Unacceptable behavior |
| :---- | :---- |
| Use welcoming and inclusive language | Harassment, intimidation, or discrimination in any form |
| Respect differing viewpoints and experiences | Trolling, insulting or derogatory comments, and personal or political attacks |
| Accept constructive criticism gracefully | Public or private harassment |
| Focus on what is best for the community and the project | Publishing others' private information without explicit permission |
| Show empathy toward other community members | Other conduct that could reasonably be considered inappropriate in a professional setting |

The two columns are not matched pairs; each is simply the list as the document gives it. The left column describes how participants should engage, including how to receive criticism. The right column names prohibited acts and ends with a broad item: anything that could reasonably be seen as inappropriate in a professional setting also counts, even if it is not named elsewhere.

Violating the Code of Conduct carries consequences that the project maintainers decide. A participant may receive a warning, a temporary ban, or permanent removal from project participation. The rules bind maintainers too: one who fails to follow or to enforce the Code of Conduct may face those same outcomes.